**Q: I've got a tunnel ID. Is there an admin call that looks up just that one MCP tunnel for my org?**

Yes. The Get Tunnel endpoint in Anthropic's Admin API, `GET /v1/organizations/tunnels/{tunnel_id}`, retrieves a single MCP tunnel by ID from the caller's organization. You put the tunnel's ID in the path and get that one tunnel back.

Be aware that this beta endpoint is deprecated. It will be removed once a migration window ends, so it is a poor foundation for anything you are building now. Its replacement is `/v1/tunnels` on the Claude API, and new integrations belong there. Keep the organization-level Get Tunnel call only in existing code that you haven't migrated yet.